Fatima, a frontend developer, pulls Claude's cloud work into her terminal and expects to land on the new branch. Instead the output includes the words `was not checked out`.

With `claude --teleport`, the Claude Code command for continuing a cloud session locally, the session's branch can be checked out only if it has been pushed to the remote. That is the first thing for her to confirm.

When the message `was not checked out` appears, the recovery has an order. She first stops any commands that Claude is still running in her checkout. After that, she takes the git commands that `claude --teleport` printed and runs them herself in her own terminal.